**Q: My client wants a readable TikTok summary comparing two date ranges I choose, which aren't a neat week or month. Am I right that PaidSync's Claude plugin can do that?**

You are. The `tiktok-results-recap` skill in the TikTok Ads Skills by PaidSync.ai plugin writes a plain TikTok Ads results recap, and it can do so for a week, for a month or for any two periods. Cost, conversions, cost per result and return are reported against target and against the previous period. Beyond the numbers, the recap describes what moved and why.